**How do Resumable Messages and zero data retention fit together? I'd like the exceptions, not just a yes or no.**

Resumable Messages, the Claude API beta that continues a long response across requests with a resumption token, are eligible for zero data retention (ZDR). Two qualifications come with that eligibility.

First, a model's own data retention requirements still apply. The feature being ZDR-eligible doesn't override what the model you call requires.

Second, message threads and Message Batches aren't eligible for ZDR. That holds whether you use them with Resumable Messages or without, so turning the feature on leaves their status unchanged.